Fifty turns into a session with a data-engineering agent, the team lead sets a new rule for how queries are written. The session also has a deadline that the agent should hear about often. Putting either in the top-level `system` field would reprocess the whole cached history.

Mid-conversation system messages on the Claude Messages API, supported on models such as `claude-opus-5-6`, cover both needs. For a policy or persona change, append a message to `messages` where the rule begins:

```json
{"role": "system", "content": "From now on, write all SQL as parameterized queries."}
```

The same mechanism suits per-turn context that needs system-level weight but changes too frequently to sit in the cached prefix. A session deadline is one example; freshness notes and tool-availability changes are others. The earlier turns stay unchanged, so prompt caching still matches them.